**`ResourceNotFoundException` when applying for the ZDR program on Bedrock. Do I keep retrying?**

That error means AWS doesn't offer the program to this account, so send the AWS account ID to your Anthropic account team.

For reference, this is the AWS CLI command that requests access to zero data retention (ZDR) for end customers on Amazon Bedrock:

```bash
aws bedrock start-trusted-access-program-account-application \
  --program-identifier anthropic-zdr-platform \
  --region us-east-1
```

When AWS does offer the program to the account, the response includes an `applicationToken`, which you put in the link that goes to the admin who accepts the terms.